Sofia, who automates reports for a nonprofit's fundraising staff, plans to post her agent's write-ups straight into Slack. Two things stand in the way: the write-ups are in Markdown, and some run very long.

The Claude Cookbook's Slack data analyst bot, built on Claude Managed Agents in Python, prepares the agent's summary before posting it. It first converts the Markdown with `SlackMarkdownConverter` from the `markdown-to-mrkdwn` package. Slack's text limit is about 4,000 characters, so the bot then cuts anything longer than 3,900 characters and appends "_(truncated)_" so readers know that text is missing.

```python
from markdown_to_mrkdwn import SlackMarkdownConverter

mrkdwn = SlackMarkdownConverter()
text = mrkdwn.convert(summary)
if len(text) > 3900:
    text = text[:3900] + "\n_(truncated)_"
app.client.chat_postMessage(channel=channel, thread_ts=thread_ts, text=text)
```

In this snippet `summary` is the agent's latest text block and `app` is the Bolt for Python Slack app. The length check runs on the converted text.